The manager of a two-person insurance office opens the instructions for her new automation and finds them full of accounting terms she never says aloud. She hesitates to let it run on its own. The gotchas file in the build-agent skill of Anthropic's Small Business plugin warns about exactly this: generic business language. A skill written in vocabulary the owner doesn't use feels like it belongs to someone else, so the owner won't trust it to run unattended, which was the whole point of building it. The file contrasts a jargon version:

```
Reconcile revenue recognition variances against booked commitments.
```

with plain wording:

```
Match the carrier file against what's booked and flag anything off by more
than USD 5.
```

The second version is the one the file prefers.